Testing your learning partner is the final stage of configuring Claude or another AI assistant as a study buddy in Claude Academy's AI Fluency for Students course. The student tries a real example from current coursework and watches whether the AI maintains its tutoring role or slips into just giving answers. If needed, the student adjusts the instructions, then saves the configuration instructions as a conversation guide for future use.